**The `/output-style` command in Claude Code**

`/output-style` switches Claude Code's output style, the instructions that set Claude's role, tone, and response format for a session. Pass the name of a style as the argument:

```text
/output-style concise
```

The general form is `/output-style <style>`. Run without an argument, the command prints the styles available to pick and marks the one currently in use. A style selected this way is saved to `.claude/settings.local.json`.